Before approving a new tool for his team, Tomás, a marketing director at an industrial equipment maker, wants two answers. How large is the pool of audiences his people could search, and does it all come from one company?

For the D&B Digital Audiences plugin in the Claude marketplace, the listing answers both. It says that marketers and media teams can discover and explore "over 80,000 audience segments across Dun & Bradstreet and our data partners" directly within Claude. The count is therefore a combined one: it covers Dun & Bradstreet's segments together with those of its data partners. When Tomás writes the number into his notes, he should record it as more than 80,000 and attribute it to Dun & Bradstreet, because it is the company's own claim about D&B Digital Audiences.